**Exit codes 0 and 1 of `claude plugin eval`**

Exit code 0 from Claude Code's `claude plugin eval` (v2.1.269 or later) means the suite passed: every case scored at or above `--threshold` and nothing else failed the run. Exit code 1 means the suite failed. Causes include a case below the threshold, a case file that failed to load, a run that failed to start or ended on an API error, no cases found, no way to ask you to trust the plugin directory, an invalid option, and a failed `--json` write.